**Most of my admin time goes to payroll and month-end. Does Claude have anything ready-made for that kind of work?**

The Claude for Small Business plugin covers both. Among its workflows are one for planning payroll, one for closing the month, and one for getting a Monday brief. You install the plugin and can customize it for your business. To see these three workflows in action, use the Claude Academy resource "Using Claude for your small business", which walks through them and shows what Claude does at each step.